**Stream first, kickoff second**

Anything that happens in a managed agent session on Claude Platform before the event stream is open won't be delivered on that stream. For that reason the first user message, the kickoff, has to be sent after the stream opens. With the Python SDK's beta namespace, that means calling `client.beta.sessions.events.send` inside the block opened by `client.beta.sessions.events.stream`:

```python
# client is anthropic.Anthropic(); session is an existing session
with client.beta.sessions.events.stream(session_id=session.id) as stream:
    client.beta.sessions.events.send(
        session_id=session.id,
        events=[{
            "type": "user.message",
            "content": [{"type": "text", "text": "Create a file and count its lines."}],
        }],
    )
```

The message goes in a list under `events`, spelled in the plural.